**Worked example: one change, three teams, several tools**

Suppose a company wants to add order tracking, which touches a web service, an orders service and a notifications service. Each has its own team and repo, and tickets live in a tracker. This hypothetical case applies the advice on Claude Code in Anthropic's article "The path to an AI-native SDLC: where and how to start."

**Connecting Claude first.** The article says to connect Claude to the systems that a change uses before adjusting review. The engineers list every place with information about order tracking: three repos, the tracker and a design document. They let Claude query each one under the access rules already in force. Then they ask Claude questions that their senior engineers can answer. One reply is wrong because it draws on an outdated design document, so they remove that document. The article's other remedy for a wrong answer is to fix the tool.

**Keeping the tracker.** Nobody has to move everything to markdown in git, since existing tools and markdown can be used together. For each artifact, the teams choose one source of truth and link the two copies. Here the tracker is authoritative for tickets and git for the spec. They begin by linking each record to its commit.

**Dividing the spec.** The spec gets one owner. Each of the three teams writes a sub-spec that links to the spec and states that team's responsibility. Before the build starts, the sub-specs are compared for gaps and overlaps.

**Deciding where intent lives.** An intent is the plan-stage artifact, written as intent.md. Anthropic's AI-native SDLC playbook suggests a dedicated intent repo only when intent spans many repos, so that condition is the one the teams weigh.